**Uploaded data.csv with the Files API and got an ID back. Is that all it takes for Claude to crunch it with code?**

Uploading is step one of three. The user message must then point to the file with a `container_upload` content block carrying that ID, and the request must include the code execution tool. Here is the full sequence with the Python SDK for the Claude API:

```python
from pathlib import Path

import anthropic

client = anthropic.Anthropic()

file_object = client.files.upload(file=Path("data.csv"))

response = client.messages.create(
    model="claude-opus-5-6",
    max_tokens=4096,
    messages=[
        {
            "role": "user",
            "content": [
                {"type": "text", "text": "Find the outliers in this CSV"},
                {"type": "container_upload", "file_id": file_object.id},
            ],
        }
    ],
    tools=[{"type": "code_execution_20250825", "name": "code_execution"}],
)
```

Note that `content` is a list here, with your instruction in a `text` block beside the file reference.